# Frequently asked questions before a first Claude Tag settings audit

**Who can use the Claude Tag API?**
Only Claude Enterprise organizations have access. The API is in beta, and its beta header is `experimental-claude-tag-2026-10-21`.

**What credential does an audit require?**
An audit runs on an Enterprise Admin API key, which the SDK samples read from the `ANTHROPIC_API_KEY` environment variable. The single scope that it needs is `read:claude_tag`.

**Which situations call for an audit?**
There are three. Claude acts in one Slack channel in a way that nobody can explain. Someone has to locate where access to a sensitive system has been attached. Or a report is due on Claude's configuration across all channels.

**What is a Bundle, and why does it matter here?**
A Claude Tag Bundle groups access, such as connectors and repositories, under one name. The API reports the channels and workspaces that each Bundle is attached to, which is how the sensitive-system question gets answered.

**Will an audit reveal the person who edited a setting?**
That question belongs to Claude Tag Activity Feed events. An audit shows which settings apply and which level supplies each value.

**Our intended configuration is kept in files. Should we audit against it?**
A different workflow fits that need. To check channels against configuration that you keep, sync settings from version control.